A slash command in Claude Code is a frequently used prompt defined as a Markdown file. Claude executes the prompt when the command is invoked during an interactive session. This definition comes from the command-development skill in Anthropic's plugin-dev plugin, which lists the key concepts behind such commands as the Markdown file format, YAML frontmatter for configuration, dynamic arguments and file references, bash execution for context, and command organization and namespacing.